An office assistant built on the Claude API with Claude Mythos 5.2 connects to a calendar service that sends its tool list again partway through a session, sometimes with a new definition under an old name. After each refresh, earlier reasoning is lost.

On models with preserved thinking, a `thinking` block's signature covers the set of `tools` that was sent when the block was produced, so changing that set invalidates the block. A same-name definition change, or a connector that re-lists, has no natural append-only form without the `inline-tools-2026-09-15` beta, which is meant for these cases. A rename-and-withdraw form exists but is rarely worth the trouble. The team should check the beta's availability on its platform first. If the beta is out of reach, they measure what the edit costs and choose `"error"` or `"drop_block"` for `prefix_mismatch_behavior`.